**A 400 error after moving from Claude Opus 4.8 to Claude Opus 5**

A request migrated from Claude Opus 4.8 may fail with a 400 error on Claude Opus 5 if it pairs effort `xhigh` or `max` with thinking turned off. Two fixes follow from the rule: lower the effort level to `high` or below, or leave thinking on, which is the Claude Opus 5 default. The setting that triggers this breaking change at the top two effort levels is `thinking: {"type": "disabled"}`.